`IZoomVideoSDKVirtualAudioMic` is the interface that a Zoom Video SDK app on Linux implements to send custom audio as a virtual microphone. It has four callbacks in the Zoom plugin's example: `onMicInitialize` stores the `IZoomVideoSDKAudioSender*` it is given, `onMicStartSend` sends the audio, `onMicStopSend` is left empty, and `onMicUninitialized` sets the sender to `nullptr`. The skeleton, with the sending loop left out, is:

```cpp
class VirtualMic : public IZoomVideoSDKVirtualAudioMic {
    IZoomVideoSDKAudioSender* sender_;
    
    void onMicInitialize(IZoomVideoSDKAudioSender* sender) override {
        sender_ = sender;
    }
    
    void onMicStartSend() override {
        // send audio through sender_
    }
    
    void onMicStopSend() override {}
    void onMicUninitialized() override { sender_ = nullptr; }
};
```